**Q: Since creating a task in the MCP Tasks Extension is strongly consistent, I assume updating and cancelling are too. Right?**

They aren't. In SEP-2663, the MCP Tasks Extension proposal created 2026-04-27, task creation is strongly consistent, but `tasks/update` and `tasks/cancel` are eventually consistent, so their effect may appear some time after the server acknowledges the request.

The difference comes from what the client depends on. At creation, a client needs to know that its task exists, or it would be left guessing whether the task was dropped. After an update or a cancel, its behavior does not hinge on the result of that operation, because it can continue polling with `tasks/get` in either case. This reflects the proposal as finalized, which is kept as a historical record, and the current MCP specification takes precedence.